**Where a picture goes in a request to Claude**

Showing Claude a picture through Amazon Bedrock uses the same message structure as sending text. A user message is made of parts, text is one kind of part, and a picture is simply added as another kind next to it. If several pictures are being sent, each gets its own entry in the user message rather than sharing one. That entry is called an image part, and it is how input reaches Claude's vision capabilities.